**CMEK and structured outputs: Claude Opus 5 compared with Claude Fable 5.2**

Customer-managed encryption keys (CMEK) change which models offer structured outputs. Structured outputs covers two features: strict tool use, enabled with `strict: true`, and JSON outputs, configured with `output_config.format`. In a CMEK organization, Claude Opus 5 supports both and Claude Fable 5.2 supports neither. Requests that such an organization moves to `claude-fable-5-2` should have both settings taken out. Checking the model's output and its tool input then becomes a job for the organization's own code.